Overriding `model` for a single Managed Agents (beta) session, through the `agent_with_overrides` form of `agent`, drops the agent's own `effort` setting. The saved level is not carried over. An override with no `effort` runs at the default effort level of the model it names, and an override that includes `effort` sets the effort level for that session.

```python
# Python: `agent` on client.beta.sessions.create
agent = {
    "type": "agent_with_overrides",
    "id": "agent_abc123",
    "model": {"id": "claude-opus-5-6", "effort": "xhigh"},
}
```